# A pairing session on async tools and ended turns

Two engineers are reading a log from an agent that calls `claude-opus-5-6` through the Claude Messages API in Python.

**Ines:** The first response has `stop_reason: "tool_use"`, so Claude is calling our report tool. Normally we run it and return the result.

**Tomas:** Yes, but this one is slow, so we use async tools. We answered the call with `status: "running"` and let the work go on.

**Ines:** Then the next response says `end_turn`. The report isn't finished, so is that a bug?

**Tomas:** It's allowed. With async tools, Claude can close its turn while a call marked as running is still in progress. Our job is to send that call's result once it's ready.

**Ines:** Suppose the `end_turn` response is empty. I remember a check for that:

```python
if response.stop_reason == "end_turn" and not response.content:
    messages.append({"role": "user", "content": "Please continue"})
```

**Tomas:** That continuation prompt is off limits while an async tool call is still running. Even in other situations it comes last, after the message structure has been fixed.

**Ines:** What would be wrong with the structure?

**Tomas:** An empty response, which is exactly 2–3 tokens with no content, usually follows tool results. One common cause is a text block placed right after a tool result. Another is returning Claude's completed response without adding anything. A plain retry repeats that second mistake, because Claude has already concluded that it's done.

**Ines:** One more entry shows `tool_use` with a server tool call that has no result block.

**Tomas:** A later response completes that call. All of this `tool_use` handling assumes the request hasn't enabled Resumable Messages, the beta feature with its own procedure.